A technical writer scripting a bot to fix broken links across a folder of Markdown files adds Claude's `text_editor` and `bash` tools to a Claude API request. She expects edited files, since Anthropic designed both tools. Her files stay unchanged, and the response holds only a request to perform an operation.

That is the intended behavior. On Claude Platform, client tools are tools that run in the developer's application, and the group has two kinds of members: user-defined tools, and tools whose schemas Anthropic defines, such as `bash` and `text_editor`. Anthropic supplying the schema does not move execution to Anthropic.

Her script must handle these tools like any function she wrote herself. It reads each `tool_use` block (Claude's structured call), performs the edit or command, and sends the outcome back to Claude in a `tool_result`.